A sports federation's developer bills Claude costs back to each national team by project. One sizable row belongs to no team, and coaches protest that they tagged their chats and ran their scouting research inside their projects.

In a Usage and Cost Analytics API report grouped by project and project tag (beta, header `analytics-usage-cost-2026-08-24`), that row with no project ID is expected. Usage outside a project lands there even if its chat or session has a tag. Usage from products that don't record a project goes there too.

The scouting work may explain more. Part of the cost of each claude.ai Research run is reported with no project ID, while the chat's own messages still count under the chat's project. Reports that include chat and session tags are diagnosed separately, through `tags.claude_apps`.